A nonprofit board member, asked to approve an AI project for low-wage workers, wants a clear statement of what a respectful version of such technology would look like. Ai-jen Poo, co-founder and president of the National Domestic Workers Alliance (NDWA), offered one in Anthropic's case study on Ask Aya, NDWA's Claude-based support tool for domestic workers. She described the promise of "dignity-driven AI" as "technology built with workers, governed by workers, and connected to the trusted support systems that help some of the most vulnerable workers in our economy build dignity, security, and voice." Her description has three parts: workers help build the technology, workers govern it, and it links to support systems they trust. At NDWA, workers chose Ask Aya's name and logo, and an AI working group meets monthly with the product team.